After a batch of bad castings, a supply chain manager asks who else can make the part. It turns out that the plant has just one qualified supplier for it, and that supplier is the one that shipped the bad castings. The supplier-quote-request skill in the Claude for Manufacturing plugin (anthropics/claude-plugins-official) has two rules for this. Whenever only one qualified supplier exists, Claude is to flag it loudly, because in the skill's words "That is the finding." When the implicated supplier, meaning the one blamed for the failure, is also the only qualified source, the skill calls this the most serious version of single-source risk and tells Claude to say so first, before presenting the RFQ package. The finding is internal and stays outside the package a supplier receives.